**Cache reads collapsed after we shipped a model router, and Claude's response now carries this. How do I read it?**

```json
"diagnostics": {
  "cache_miss_reason": {
    "type": "model_changed",
    "cache_missed_input_tokens": 41850
  }
}
```

A `*_changed` type from Claude API cache diagnostics, combined with low or zero `usage.cache_read_input_tokens`, means the request differs from the one you named in `previous_message_id`. Fix the cause that `type` indicates:

- `model_changed`: the prompt cache is per-model, so hold the model constant within a cached conversation.
- `system_changed`: keep the system prompt byte-stable.
- `tools_changed`: send the same tools in a fixed order with deterministically serialized schemas.
- `messages_changed`: treat history as append-only.

Here, your router picked a different model. Only the earliest divergence is reported, so another may appear after this fix.